# Reference card: `initial_events` on a Managed Agents session

**What it is.** An optional array on the Claude Managed Agents session create request (beta header `managed-agents-2026-04-01`). A session is an agent instance in an environment, and this field hands it its first events at creation.

**Spelling by SDK.**

| Language | Seeding field |
| --- | --- |
| Python | `initial_events` |
| Java, PHP | `initialEvents` |
| C#, Go | `InitialEvents` |

C# and Go also write the `agent` field as `Agent`.

**Effect.** A non-empty array starts the agent loop during the create call, so the session arrives in `running` status and needs no further request. Events are processed in the order listed. An empty array changes nothing compared with leaving the field out.

**Event types.** Only `user.message` and `user.define_outcome` are allowed. The request cannot include `user.tool_confirmation`, `user.tool_result`, `user.custom_tool_result`, `user.interrupt` or `system.message`.

**Same name, different rule.** Scheduled deployments also have an `initial_events` field, and theirs accepts `system.message`. A session's does not.

**Numbers to remember.**

| Limit | Value | Result when exceeded |
| --- | --- | --- |
| Events in the array | 50 | Not accepted |
| File-sourced `document` content blocks | 100, summed over the whole array | Status 400 |
| Request body | 32 MB | Status 413 |

Because the `document` count is a sum over the array, spreading blocks across more events does not raise the ceiling.

**Amazon Bedrock.** Read the Claude Managed Agents for Amazon Bedrock documentation first, since some session material does not apply on that platform.